Saving tokens has a specific side effect on the Claude model described as the best combination of speed and intelligence: at its `low` level it verifies its own work less. The suggested path is to set `medium` explicitly first and only afterward compare the remaining levels on your own tasks. This guidance concerns the effort parameter on Claude Sonnet 5.6, a model that supports all five effort levels.